**Does a run come with its own model capacity?**

Launching dozens of agents through a workflow run (one execution of a program the agent wrote) in Claude Managed Agents (beta) brings no separate allowance for model requests. If a nightly job already uses most of the organization's capacity for a model, threads on that model share what remains. Keep some headroom for the run or ask for an increase. The limits in play are the organization's Messages API rate limits, for whichever model each thread uses.